The path `/v1/memory_stores/{memory_store_id}` identifies one memory store in the Claude Memory Stores beta API, with `{memory_store_id}` standing for that store's ID. Retrieval and update both use it:

```
GET  /v1/memory_stores/{memory_store_id}
POST /v1/memory_stores/{memory_store_id}
```

GET retrieves the store, and POST updates it.